A dangerous option combination that needs only a few changes from the default configuration is likelier to be deployed than one needing many. That distance from the defaults, together with how exposed the affected mechanism is, determines the ranking of findings. Claude applies both measures when reporting results in the Configuration Interaction Audit, which is stage 3 of the attack-surface-analysis skill in the Claude Security plugin.